**May text accompany tool results?**

Whether text can share a user message with `tool_result` blocks depends on the situation in the Claude API. Text in front of the results, or a `tool_use` block left unanswered, leads to `tool_use ids were found without tool_result blocks immediately after`; the remedy is to answer every call and move results ahead of the text. The rule tightens when a server tool is still waiting and the last `stop_reason` was `tool_use`. Then the message holds one `tool_result` for each client `tool_use` block and nothing further, because trailing content causes `was found without a corresponding ... block`.